`/techdebt` is one of the skill ideas suggested by Anthropic's Claude Code team: a command that runs at the end of every session to find duplicated code. A skill is a workflow you define yourself in `.claude/skills/<name>/SKILL.md`. The team offers two other ideas. One is a command that syncs 7 days of Slack, GDrive, Asana and GitHub into one context dump. The other is a set of analytics-engineer agents that write dbt models, review code and test in dev.